Godot Game Design is a plugin listed in the Claude marketplace. Its listing says that a user describes a game and gets it finished in Godot. The finished game takes one of three forms: a Windows program, an Android app or a web page that can be sent to friends. In the listing's own words, the offer is "Describe a game and get it finished in Godot."